Claude Mythos 5 shares a Claude Platform documentation page with Claude Fable 5. The page is titled "Introducing Claude Fable 5", and its address is `https://platform.claude.com/docs/en/about-claude/models/introducing-claude-fable-5.md`. For both models it sets out capabilities, API changes and availability stages. Although only Fable appears in the title, readers interested in Claude Mythos 5 use the same page.